The developer of a gym's coaching chatbot has started a list of trigger words such as "latest", "study" and "new". Her plan is for her Python code to scan each message and judge whether Claude, running on Google Cloud's Vertex AI, ought to look something up online. The list keeps missing questions that contain none of those words.

Claude's built-in web search tool makes the keyword list redundant. When the web search schema is included in the tools list, Claude automatically decides when to search based on the question.

```python
web_search_schema = {
    "type": "web_search_20250305",
    "name": "web_search",
    "max_uses": 5
}
```

A member who asks "What's the best exercise for gaining leg muscle?" might trigger a search for current fitness research. That search is possible rather than guaranteed, because the decision rests with Claude.